**Checking whether Claude lost earlier reasoning on a successful request**

A request to Claude Sonnet 5.5 can succeed even though the Claude API removed a thinking block from it. That occurs after an edit to an earlier turn when `prefix_mismatch_behavior` is `"drop_block"`, a setting inside `thinking.block_binding` used with the `thinking-binding-controls-2026-08-01` beta header. To detect the removal, look for an entry like this one:

```python
{'type': 'thinking_dropped', 'path': 'messages.1.content.0', 'reason': 'prefix_binding_mismatch'}
```

Here `path` locates the removed block. Such entries are listed in `input_transformations`, which Python SDK code reads with `response.to_dict().get('input_transformations')`.